Scoping specialized skills to groups is the recommended way to handle a Claude skill that is relevant to only one team, and it is available on Enterprise plans. The skill is bundled into a plugin, and that plugin is assigned to the team's group instead of the skill being provisioned to everyone. Members of the group see the skill, and members outside the group don't. Skills delivered this way appear in chat (on the web and the "Chat" tab in Claude Desktop), in Claude Cowork, and in Claude Code in the terminal for users who sign in with their Claude account.